The config schema of a hotel-review digest has two fields for every model, one labeled "Anthropic name" and one labeled "AWS name". A developer adding Claude Platform on AWS wonders what long resource identifier belongs in the second field.

For this platform, the second field is unnecessary. Model IDs on Claude Platform on AWS are identical to the first-party Claude API's. Bedrock-style ARNs (AWS resource identifiers) and `anthropic.` prefixes are not used. The `model` value is the plain ID, such as `claude-fable-5-2`, `claude-opus-5-6`, `claude-sonnet-5-6` or `claude-haiku-5-5`. With the Python SDK's `AnthropicAWS` client (in beta), a call to Claude Sonnet 5.6 looks like this:

```python
from anthropic import AnthropicAWS

client = AnthropicAWS()

message = client.messages.create(
    model="claude-sonnet-5-6",
    max_tokens=1024,
    messages=[{"role": "user", "content": "Summarize: great pool, slow elevator."}],
)
```